**Would a before-and-after pair of tab snapshots in one tool result help Claude follow what happened?**

It isn't allowed. Each `tool_result` holds at most one `browser_state` block, the tab report of the Claude API's browser use tool (`browser_toolset_20260801`), and that block describes the tabs open after the call. Two further conditions apply. The result must answer a call to one of the browser toolset's members, such as `navigate` or `left_click`, so results for your other tools can't carry it. The result also can't have `is_error: true`. To say that there's no tab state to report, leave the block out of the result.